Claude Opus 5.5 and Claude Sonnet 5.5 each take 286 tokens for the tool use system prompt, the prompt that the Claude API adds automatically when a request uses `tools`. For Claude Opus 5.6 and Claude Sonnet 5.6 the figure is 285 tokens. Both numbers apply when `tool_choice` is `auto` or `none` and at least one tool is provided, and they exclude tool definitions and tool content blocks. None of these four models has a listed count for `any` or `tool`.